A grant-writing assistant for nonprofits has saved request bodies from an older Claude model. Its developer sends them unchanged to Claude Fable 5.2 to count how often edited history invalidates earlier reasoning, and the resulting 400s turn out to have nothing to do with edits.

Claude Fable 5.2 rejects certain request shapes before the preserved-thinking check, which matches `thinking` blocks to the conversation before them, ever runs. A capture is rejected if it contains any of these:

- `thinking.type` set to `enabled` or `disabled`
- a forced `tool_choice` of `any` or `tool`
- non-default `temperature`, `top_p` or `top_k`
- an assistant prefill as the last message

These rejections say nothing about prefix breaks, meaning edits to what was already sent. The developer lists which shapes appear in the capture and converts them first, then measures.